**Which environment writes a person's plugin cannot make**

A plugin a person installs in Claude Code may set environment variables, but not those held as pinned. It cannot set or unset a variable from the managed settings' `env`, however the name is cased, nor those controlling a model request's destination, signing and merged body. `CLAUDE_CODE_PROCESS_WRAPPER` joins them when managed settings name a launcher with `processWrapper`. Such an attempt from the `user` tier is refused by name; a built-in writing the same variable goes on past that tier. The rule lives in the sec-default mod's handling of `env.set`.